Priya runs the engineering platform at a logistics company on Claude Enterprise. She restricted which models developers can pick in Claude Code, and she wants the same approved list to cover developers who leave the model choice on Default.

Her existing restriction is `availableModels`, an allowlist in Claude Code managed settings that limits model selection. Managed settings are the organization-wide configuration that user and project settings cannot override. The companion setting `enforceAvailableModels` extends that allowlist to the Default model option, so Priya adds it alongside her `availableModels` entry:

```json
{
  "enforceAvailableModels": true
}
```

As an Owner, she can define it in the admin console under Organization settings, Claude Code, Managed settings. Every Claude Code client signed in to the organization fetches these server-managed settings at startup and polls hourly for updates.